**Why scheduled jobs in Claude Tag don't widen access**

Setting up recurring work for Claude in a Slack channel gives the creator no extra reach, because a Claude Tag scheduled job uses the channel's credentials and is bounded by what the channel can access. Creating, listing, and disabling those jobs requires no manager or Owner role. Writing channel memory doesn't either, and neither does running `/remove` to take Claude out, provided the Slack admin hasn't restricted that. All of these actions are open to any channel member.